# Who Decides How Much Claude Thinks? Adaptive Thinking, Effort and Claude Fable 5.1

Earlier Claude models offer extended thinking, a manual mode in which the developer sets `budget_tokens`. Adaptive thinking shifts that decision to the model, which judges how much to think while the developer steers depth through the `effort` parameter. On Claude Fable 5.1 adaptive thinking is the only thinking mode, and it is always on.

The current lineup is adaptive too, although labels and defaults vary:

| Model | Thinking | Default `effort` (Claude API) | Reliable knowledge cutoff |
| :-- | :-- | :-- | :-- |
| Claude Fable 5.1 | Adaptive (always on) | `high` | June 2026 |
| Claude Fable 5.2 | Adaptive (always on) | `high` | June 2026 |
| Claude Opus 5.6 | Adaptive (always on) | `medium` | October 2026 |
| Claude Sonnet 5.6 | Adaptive (always on) | `medium` | October 2026 |
| Claude Haiku 5.5 | Adaptive | `medium` | June 2026 |

Claude Haiku 5.5 is the one model here without the "always on" label. A request that leaves `effort` unset runs at `high` on either Fable model and at `medium` on the other three, so a comparison across these models should set the level explicitly. The last column gives the date through which each model's knowledge is most extensive and reliable, and it shows that Opus 5.6 and Sonnet 5.6 reach later than both Fable models.

Two related features matter in long conversations. Per-message effort changes the effort level partway through a conversation without invalidating the prompt cache. Preserved thinking determines when the thinking blocks that Claude Fable 5.1 has produced stay usable, both across model switches and across changes to the conversation. For long-horizon and agentic work, Anthropic also publishes prompting guidance written specifically for Claude Fable 5.1.